Pitch, the presentation plugin for Claude, offers two ways of building a deck, according to its Claude marketplace listing. In the first, the user describes what they want and Pitch creates it in the style of the user's template. In the second, Pitch fills in variables from the user's data, an approach the listing says is for precise results.